**How Claude Desktop on 3P finds the AWS CLI**

Before it can run `aws sso login` for a named AWS profile used with Amazon Bedrock, Claude Desktop on 3P has to locate the AWS CLI. It looks in the `PATH` of the environment that launched it, in the `PATH` of the user's login shell, and in standard install locations, which on macOS include `/opt/homebrew/bin` and `/usr/local/bin`. An administrator whose devices keep the CLI elsewhere, or who wants a single specific binary used everywhere, puts the executable's absolute path in `inferenceBedrockAwsCliPath`.